Priya runs the night shift at a managed IT help desk. She assumed she would have to paste her sorting rules under every new escalation, so she saved them in a note for quick copying.

The note is unnecessary with Claude Tag. The triage instruction is sent once, in the escalations channel, as a standing responsibility: a job that Claude keeps doing after the first message. From then on, Claude sets a severity and an owner on each new escalation, whether or not anyone tags it. Each reply goes in that escalation's own thread, so four escalations get four separate replies in four threads.

Two conditions apply. The team's ticketing tool should be connected, and proactive replies must be on for the channel, since that is what lets Claude triage without being tagged.